**`resources` with more than one repository (Claude Managed Agents, Ruby)**

`resources`, the array of session resources given to `client.beta.sessions.create`, can contain several hashes of type `github_repository`. Every hash mounts one GitHub repository into the same session of the beta Claude Managed Agents API. Each is complete in itself, with its own `url`, `mount_path` and `authorization_token`. This Ruby example mounts two repositories side by side under `/workspace`.

```ruby
resources = [
  {
    type: "github_repository",
    url: "https://github.com/org/frontend",
    mount_path: "/workspace/frontend",
    authorization_token: "ghp_your_github_token"
  },
  {
    type: "github_repository",
    url: "https://github.com/org/backend",
    mount_path: "/workspace/backend",
    authorization_token: "ghp_your_github_token"
  }
]
```